Better vision in the underlying model widens the range and raises the quality of what Claude Design can produce, according to its builder, Anthropic product designer Nate Parrott. For presentation-worthy decks and memos, he pointed in his July 24, 2026 article to a model that read charts, diagrams and screenshots better than earlier Opus models did. That model was Claude Opus 5, the newest Opus-class model at that date.